**How to turn on session recording in the Diversion plugin for Claude Code**

Diversion is a plugin listed in the Claude marketplace. It links Claude Code conversations to commits, both in Diversion and in synced Git repositories, so that a user can ask why a change was made. The steps below cover the move from a freshly added plugin to one that records sessions.

1. Confirm that dv is available. The plugin requires it.

2. Open the plugin's configuration from inside Claude Code. Session recording is off by default, so adding the plugin does not start it.

```
/plugin configure diversion@diversion
```

3. Turn on the setting named "Record sessions".

4. Restart Claude Code. The restart is part of the procedure and comes after the setting has been changed.

5. To look at the plugin's state in the session you are now working in, run the status command, which shows the Diversion plugin checkpoint state for the current session.

```
/checkpoint-status
```

Three of the plugin's included components are named for the moment at which they run. SessionStart runs when a session starts, PostToolUse runs after a tool call, and SessionEnd runs when a session ends. Between them they cover the opening of a Claude Code session, the point following a tool call, and the session's close.